Existing workspaces on Claude Platform can have Enterprise Frontier Safeguards (EFS) turned on, but not through the steps for creating a new workspace. A separate procedure, "Existing workspaces and Legacy ZDR" (ZDR is Zero Data Retention), applies. There is a caveat for a workspace that carries traffic: some of its requests can remain uncovered by Access Transparency, the record of Anthropic personnel accessing covered data, for as long as those requests are kept.